**Effort: its side effect on notes between tool calls**

Effort is a request setting on the Claude API, and its level influences how many progress updates appear. A progress update is a short note that Claude writes before a tool call, returned as its own `thinking` block. On the models that support this beta feature, such as Claude Opus 5.6, Claude Fable 5.2 and Claude Sonnet 5.5, higher effort leads to fewer updates. Claude can skip the note before any tool call, so an application that raises effort should expect more calls with no note, and can ask for updates in the system prompt.